The tool name "calculator" and its `expression` parameter were both reviewed by agents in the Claude Cookbook "Tool evaluation" sample report (September 2025), from a recipe whose agent loop is set to `claude-sonnet-4-6`. The name was judged clear and descriptive. The parameter was called intuitive or straightforward, but the agents said it lacked documentation of its syntax requirements and limitations, which they listed as something to add.